In-app AWS sign-in (`inferenceBedrockSso*` keys) in Claude Desktop on 3P with Amazon Bedrock shows a **Sign in with AWS** page at first launch. The user approves in the browser, and the app closes the sign-in page. Re-authentication comes when the IAM Identity Center access portal session expires, which defaults to 8 hours and is configurable up to 90 days. The app prompts in-app, and no terminal is needed.